**Proving that custom Auto mode rules took effect**

A blocked harmless command is the evidence that Claude Desktop on 3P is applying an organization's rules for the Auto mode safety classifier. Ask Claude, in an Auto mode session started after quitting and reopening the app, to run something like `logger`, and watch for the classifier to stop it. The setup for this test is a single device whose `autoModeRules` value has a `hard_deny` entry such as `"Never run the logger command"`.